Three events can end a pause in a Claude Messages API conversation: a running tool call's result becomes ready, any `timeout_seconds` in the waiting call's input elapses, or the developer's `max_wait_seconds` runs out. Application code has to watch for these itself after the model calls `wait` (tool type `wait_20261101`), since the API holds nothing open. The follow-up request carries one `tool_result` answering the `wait` call, plus a `tool_result` for every finished result, each tagged with the `tool_use_id` of its original call.

```json
{
  "tools": [
    {"type": "wait_20261101", "name": "wait", "max_wait_seconds": 60}
  ]
}
```